**Q: I keep guessing model names for the `fallbacks` list and getting "not a valid fallback target." Is there a way to look up what's allowed for Claude Sonnet 5.6?**

Retrieve the model and read its `allowed_fallback_models` field, which holds the permitted targets for server-side fallback, the Claude API beta that retries a refused request on another model. Include the beta (`server-side-fallback-2026-07-01`) on the lookup:

```text
GET /v1/models/claude-sonnet-5-6
```

Choose your entries from that list. The 400 error you're seeing has three possible causes: the entry names a model outside the requested model's list, it names the requested model itself, or it names a model that you can't access. Some models have no fallback models at all, such as Claude Haiku 5.5; for those, remove `fallbacks` and retry in your client.